The business profile in smb-onboard, the setup skill of Anthropic's Small Business plugin, must be shown to the owner as a draft before Claude writes it, according to the skill's pass criteria. The example profile, for a made-up hardware store, has nine fields:

```
Business: Hardware store — retail and light contractor supply
Size: 4 people (including owner)
Top headaches: cash flow gaps · slow-paying contractors · scheduling part-timers
Connected tools: Xero, Gmail
Country: AU
Currency: AUD
Financial year end: 30 June
Weekly cadence: weekly check-in every Monday
Onboarded: 2026-04-23
```